A protocol writer benchmarking a new design needs to know which outcome measures a disease area normally uses, as in "What are the most common primary endpoints used in Phase 3 diabetes trials?" Claude can answer by finding shared endpoint patterns across many trials, which is called aggregate analysis. When only one study matters, single-trial analysis lists every endpoint under that study's NCT ID. Both modes belong to `analyze_endpoints`, part of Claude's ClinicalTrials.gov connector.